While preparing a list of tools for his agency's clients, a freelance social media consultant pauses over one entry in the Claude marketplace. It has a social network's name in its title, and he wonders whether he can describe it as that network's official product.

He cannot. Bluesky Posts Skills by Automations.app is a set of independent writing skills that Automations.app developed for use with Bluesky. Its listing states that it is "Not affiliated with, sponsored by, or endorsed by Bluesky." The word Bluesky in the title names the network that the skills are written for, while the company responsible for them is Automations.app. An accurate line in the consultant's list credits Automations.app as the developer, calls the skills independent, and avoids any wording that suggests Bluesky made, funded or approved them.